**Size and breadth limits for an organization's IP allowlist**

A newly added range may be at most as broad as `/8` for IPv4 or `/32` for IPv6, and a request may not take the list beyond 1,000 ranges. The `ip_ranges` body array is declared with `maxItems` 5000, but that figure does not raise the 1,000-range growth limit. These rules belong to Replace IP Allowlist, the beta Claude API endpoint at `POST /v1/organizations/ip_allowlist`. An overly wide new range returns 400 with `ip_allowlist_range_too_broad`, and excess growth returns 400 with `ip_allowlist_too_many_ranges`.